**Proposal review notes: "show me where it says that" button for a board game rules helper**

The proposal adds a button that reveals the rulebook passage behind each of Claude's rulings. Reviewers raised three points.

**Does a platform feature already cover this?** Yes. Citations, part of the Claude API, returns the exact supporting passages when Claude answers questions about documents included in the request. That lets the team check rulings against the rulebook and lets players see the passage themselves.

**Could a prompt instruction do the same job?** The draft suggested telling Claude to name its sources. Reviewers preferred the built-in feature for two reasons. The API parses each citation into a defined format and extracts the quoted passage (`cited_text`) directly, so pointers to the provided documents are guaranteed valid. Anthropic's evaluations also found the feature significantly more likely than purely prompt-based approaches to cite the most relevant quotes. A button that opens a passage needs both properties.

**Does the undecided hosting choice matter?** Not for availability. Citations has stable status on the Claude API, Claude Platform on AWS, Microsoft Foundry, Amazon Bedrock, Amazon Bedrock (bedrock-runtime), and Claude Models on Google Cloud in both the Anthropic managed and Google managed forms. It is also eligible for zero data retention (ZDR), with restrictions that apply to Covered Models.

**Limit recorded.** The rulebook is a PDF with setup illustrations. Its extracted text can be cited, but the pictures can't, since Claude cites text and not images.

**Outcome.** Approved, using the citations feature instead of the prompt instruction.